**Can `axt-verify` exit `1` for reasons that have nothing to do with any single event?**

It can. The checkpoint, the signed statement committing to your Access Transparency transparency log (in beta), can fail by itself. These are the cases:

- The origin is wrong.
- A key built into your release has no valid signature on it.
- It is not a well-formed signed note, for example because the root hash is not 32 bytes.
- The log shrank, or cannot prove that it extends the checkpoint you saved. The output then includes both checkpoints and the proof.
- Two signed checkpoints have the same tree size but different root hashes. The output includes both.

Keep the state file and output when any of these occurs.